**Why did my web search request to Claude stop before finishing?**

*Response came back with `pause_turn`. Do I send a "please continue" message?*

No user message is needed. With server tools such as web search, the Messages API runs a server-side sampling loop, and `stop_reason` is `pause_turn` when that loop reaches its iteration limit, 10 by default. Add the paused content unchanged as an assistant message and resend with the same `tools`. In the Python SDK:

```python
if response.stop_reason == "pause_turn":
    messages.append({"role": "assistant", "content": response.content})
    response = client.messages.create(
        model="claude-opus-5-6",
        max_tokens=4096,
        messages=messages,
        tools=tools,
    )
```

If the paused response includes a `container`, send its ID back too. A request that enables Resumable Messages (beta) continues with its resumption token instead.